Priya runs a small tutoring business and wants her own browser-based video room, but she has no idea in what order to wire things up. The Zoom plugin's video-sdk/web skill, found in the partner-built folder of Anthropic's knowledge-work-plugins repository, answers this with a universal 5-step pattern for the Zoom Video SDK for Web, Zoom's JavaScript library for custom video sessions:

1. Create the client.
2. Initialize the SDK.
3. Join the session.
4. Get the stream.
5. Use features and listen to events.

The order matters because the stream object is unavailable until the session is joined. The skill names `concepts/sdk-architecture-pattern.md` as its master document and says to start there when implementing any specific feature, since understanding the pattern lets a developer implement any feature.